# Questions and answers: 529 errors, containers and applied edits in the Claude Messages API

These answers concern `POST /v1/messages` on the Claude API, as described in the beta API reference.

**Which specific error codes come with HTTP status 529?**
The endpoint's error list has two: `compaction_unavailable` and `resumption_token_check_unavailable`. The code is the value of `error.details.error_code` in the response body. Any method can also return the general HTTP errors.

**My request with `resumption.token` got `resumption_token_check_unavailable`. Is the token lost?**
No. The token, which comes from a paused response, remains usable. The server is unable to check it for a temporary reason, and the remedy is to resend the same request.

**Will I always see 529 for these codes on a streaming call?**
Only when the API rejects the request before the stream starts. Once streaming has begun, the status is already 200 and the error arrives through the stream without its own status.

**What does `container` hold in a successful response?**
In the beta example response it has an `id`, an `expires_at` timestamp and a `skills` list. The one skill entry shown is:

```json
{"skill_id": "pdf", "type": "anthropic", "version": "latest"}
```

**Where do I find counts of cleared tool uses and input tokens?**
Look in `context_management.applied_edits`, which is a list. The beta example contains one entry, of type `clear_tool_uses_20250919`, with the fields `cleared_tool_uses` and `cleared_input_tokens`:

```json
{"cleared_input_tokens": 0, "cleared_tool_uses": 0, "type": "clear_tool_uses_20250919"}
```